**Q: I'm fairly new to backend design, and a teammate keeps mentioning "planes" in the Zoom plugin's distributed meeting architecture. What does that mean?**

A plane here is one side of the system with its own job. The distributed meeting architecture in the partner-built Zoom plugin (repository anthropics/knowledge-work-plugins) calls the idea "separation of planes" and defines two of them. The command plane covers the REST APIs that create and update meetings, so it handles the requests that your system sends to Zoom. The event plane covers webhook ingestion and asynchronous projection: it receives the events that Zoom sends to you, and workers later apply those events to stored meeting state. In the reference topology, the Meeting Command Service does the command-plane work, and Webhook Ingress with its queue and projection workers does the event-plane work.